The onboarding wiki at Leila's marketing agency has a line telling new hires to click a URL to join the company's Claude organization. It worked all spring, but four months on, a new copywriter reports that it gets her nowhere, and nobody has touched the settings.

The URL is the organization's invite link, a Team and non-SSO Enterprise plan feature for joining without an individual email invitation, and it has simply aged out. Invite links expire automatically 90 days after they are created. Prospective members can't use an expired link, so someone with the Admin role or above has to regenerate it. Regenerating creates a new link, which Leila then pastes into the wiki in place of the old one. The replacement has the same 90-day lifespan, counted from its own creation.